Whether a tool failure shows up in the logs of the Anthropic Python SDK depends on the type of exception. An ordinary exception escaping from a tool, such as a `@beta_tool` function, is logged. A deliberate error response produces no log entry, and the exception that marks an error as deliberate is `ToolError`:

```py
from anthropic.lib.tools import ToolError
```

The model learns of the failure in both cases. It receives the `repr()` text for an ordinary exception, and the string or content blocks for a `ToolError`, limited to text blocks when the error comes from a browser or computer toolset.